Pricing for Enterprise Frontier Safeguards (EFS, in beta) has no Anthropic fee, but your cloud provider bills you for storage, reads, writes and key operations, plus any applicable network transfer. On Claude Models on Google Cloud (Anthropic managed), the bucket is in Google Cloud Storage, and you choose its cloud account and region before you start. Anthropic reads and writes the bucket from its own regions, which can affect your network transfer costs.